**From Claude's tool requests to the next API call**

Four steps follow a Claude Messages API reply that requests tools: collect the `tool_use` blocks, store Claude's reply, add one user message of `tool_result` blocks, and send the updated history. In the Anthropic Python SDK the first three look like this:

```python
tool_calls = [block for block in response.content if block.type == "tool_use"]
MESSAGES.append({"role": "assistant", "content": response.content})
MESSAGES.append({"role": "user", "content": [
    {"type": "tool_result",
     "tool_use_id": tool_call.id,
     "content": process_tool_with_maybe_batch(tool_call.name, tool_call.input)}
    for tool_call in tool_calls
]})
```

`MESSAGES` then goes out in a new request. The helper `process_tool_with_maybe_batch` executes ordinary tools and expands `batch_tool`, a meta-tool wrapping several calls. This is the batch-aware loop from the Claude Cookbook batch tool notebook of March 5, 2025.